# Decision guide: an MCP resource or a tool call for giving Claude a document?

An application built on the Model Context Protocol (MCP) can get server-side information to Claude through tool calls, or it can use resources. A resource is data that an MCP server exposes for direct inclusion in a prompt.

**Does the user name the document?** If so, a resource fits well. Suppose a user types "@report.pdf" in a message. The application asks its MCP client, the component that talks to the server, to fetch the matching resource, for example the one at `docs://documents/report.pdf`. It then includes the contents in the prompt that goes to Claude.

**Is the aim simply to supply context?** Resources exist for this purpose. They make server data available to prompts without requiring tool calls to reach it.

**Do speed and efficiency matter?** Here lies the key advantage of the resource approach. The document text is already in the prompt when Claude receives it, so the tool calls for retrieving it drop out of the interaction, which makes it faster and more efficient.

**Will several parts of the application need the data?** A single `read_resource` function in the MCP client can serve all of them. It works as a building block that other components call for three kinds of job:

- fetching the contents of a document,
- listing the resources that are available,
- integrating resource data into prompts.

The choice has one requirement on the client side. Resources defined on a server are usable only once the MCP client has a way to request them, which is the role `read_resource` fills.